**Recognizing a code execution output block in the Claude beta Messages API**

A block whose `type` reads `"code_execution_output"` and which carries a `file_id` string matches two object definitions in the Claude beta Messages API. Both definitions consist of just those two fields. One is named `BetaCodeExecutionOutputBlock`, and the other, with the `Param` suffix, is named `BetaCodeExecutionOutputBlockParam`.

```
BetaCodeExecutionOutputBlock
  type: "code_execution_output"
  file_id: string

BetaCodeExecutionOutputBlockParam
  type: "code_execution_output"
  file_id: string
```